The Fitch Solutions plugin in the Claude marketplace lists 18 tools in total. Every tool name starts with one of two prefixes. Eight names begin with `rdr-`, such as `rdr-get-ratings` and `rdr-ask-research`, and the other ten begin with `cs-`, such as `cs-get-companies` and `cs-get-key-metrics`.